**Q: Web search reached Claude Code too, not just the API, didn't it?**

It did. Anthropic's May 7, 2025 announcement of web search on the Anthropic API said the capability was also available in Claude Code, adding the latest information from the web to development workflows. With web search enabled, Anthropic said, Claude Code can access current API documentation, technical articles, and other information on development tools and libraries. Anthropic named three situations where this is particularly valuable: working with new or rapidly evolving frameworks, troubleshooting obscure errors, and implementing features that require version-specific API references.